An employee ID or a short login name is not an email address, yet Ping Identity setups for Claude sometimes map such values to the email field by mistake. In PingFederate with LDAP this happens through `sAMAccountName` or `uid`; in PingOne it happens through `username`, which might hold something like `testuser1`. To keep SCIM-provisioned seats in a Claude Enterprise or Console organization matching SSO logins, source email from LDAP `mail` in PingFederate, and from Email Address (`email`) in PingOne for SCIM and SAML/OIDC alike.